# Checklist: why a Claude Code self-hosted orchestrator won't start

The orchestrator in Claude Code self-hosted environments (public beta on Team and Enterprise plans) validates several flags when it launches. Work through these if `claude self-hosted-runner orchestrator` fails at startup.

**Is the hook timeout too close to the lease?** `--hook-timeout` ends the process tree of a `spawn-runner` hook, the hook that starts runners, after 60 seconds by default. Add the 5-second kill grace, and the sum has to be lower than `--expected-spawn-seconds`. Against the default of 120, `--hook-timeout 115` fails because the total equals 120, while `110` passes. A separate flag, `--hook-concurrency` (default 4), sets the number of hooks allowed in parallel and the number of spawn requests claimed per poll.

**Is the Agent Proxy URL usable?** An unusable URL causes an exit at start. `--agent-proxy-url` overrides `SELF_HOSTED_RUNNER_AGENT_PROXY_URL` in the orchestrator's environment, so inspect the flag first. Once the orchestrator runs, the hook gets the URL in that variable and must set it on every runner. The same duty applies to `SELF_HOSTED_RUNNER_NO_AGENT_PROXY_SESSION_TOKENS`, which carries `--no-agent-proxy-session-tokens` (off by default, and used to make runners register directly).

**Is the drain longer than an hour?** `--shutdown-drain-sec` can't exceed `3600`. It sets how long running hooks and an unanswered poll may continue after `SIGTERM`, once polling for spawn requests has stopped. At its default of `0`, running hooks are stopped immediately. It requires Claude Code v2.1.299 or later.

**Does `--health-host` say anything other than `127.0.0.1`?** Any other value causes an exit. The flag, available from v2.1.334, confines `/healthz` and `/metrics` to loopback, which breaks clients that connect over the network. Without it, both endpoints listen on every interface.